An engineer at a telecom company that resells phone service is integrating its number inventory with Zoom Phone. Her system must view, add, switch on and remove numbers, and she is filling in the app's list of OAuth scopes, the permission strings tied to each API endpoint.

The Carrier Reseller table in the granular scopes reference of the partner-built Zoom plugin for Claude has four endpoints, each with its own scope. List phone numbers uses `phone:read:list_carrier_numbers`. Create phone numbers uses `phone:write:carrier_number`. Activate phone numbers uses `phone:update:carrier_number`. Delete a phone number uses `phone:delete:carrier_number`. All four are listed with an `:admin` or `:master` suffix, as in `phone:update:carrier_number:admin`.

Creation and activation are listed under different verbs, `write` and `update`, so a flow that creates numbers and then activates them calls for both scopes.